To audit 37 Claude project areas, an engineer at a furniture-rental company starts writing a loop that fetches ten, remembers its place and asks for ten more.

The Python SDK already does that bookkeeping. List Workspaces in the Claude Platform Admin API returns results in pages, and iterating over the result fetches further pages as needed. With an Admin API key in `ANTHROPIC_API_KEY`:

```python
client = anthropic.Anthropic()

workspaces = client.organization.workspaces.list(limit=10, include_archived=False)

for workspace in workspaces:
    print(f"{workspace.id}: {workspace.name}")
```

Here `limit=10` is the page size, not a ceiling on the total, so the loop continues past the first ten until no pages remain. `include_archived=False` leaves archived workspaces out. One entry is still absent from this output: List Workspaces includes the organization's default workspace only when `include_default=true` is passed.